SEP-1850, the Model Context Protocol (MCP) process proposal accepted on 2025-11-28, named four problems with the issue-based process for SEPs (MCP's proposals). Content was dispersed across GitHub issues, linked documents and pull requests, which made review and archival difficult. Long-form specifications kept in issue bodies made iterative edits and multi-contributor collaboration harder. GitHub issues lacked the version control capabilities of Git-managed files. Finally, the process had no clear mechanism for tracking status transitions and keeping different sources of truth consistent.